**Publishing a new release of an existing plugin**

Lucía's team improves its sales add-on every sprint. Her first plan was to register a brand-new add-on for each release, with names ending in "-v2" and "-v3", and to track them in a wiki table.

An organization plugin has versions of its own, so the workaround is unnecessary. In the Anthropic TypeScript SDK, the beta method `client.beta.organization.plugins.versions.create` adds a version to a plugin through POST /v1/organizations/plugins/{plugin_id}/versions and returns a `BetaPluginVersion`. The companion `versions.list` does a GET on the same path and returns a `BetaPluginVersionsPageCursor`, which can replace the wiki table. Both take the plugin ID as their first argument.

```ts
const version = await client.beta.organization.plugins.versions.create(pluginID, { ...params });
const history = await client.beta.organization.plugins.versions.list(pluginID, { ...params });
```

`client` is the SDK client, and `params` stands for each call's parameters.